`--stack-name` in the Enterprise Frontier Safeguards (EFS) storage deploy command has to carry the same value as the `RoleDigest` parameter, the 20 characters that make the stack's role names its own. The required form is `anthropic-storage-<RoleDigest value>`. If the two disagree, CloudFormation reports an error about `Fn::Select` and nothing is changed, so the fix is to put the right value in both places. A stack that already has another name cannot take this template file. Keep that stack as it is and contact Anthropic.